# How to set up `bootstrapOidc` for Okta in Claude Desktop on 3P

The `bootstrapOidc` key tells Claude Desktop on 3P which OpenID Connect (OIDC) identity provider signs users in for the bootstrap server, the endpoint that returns per-user configuration. These steps suit Okta or another provider that requires an exact port match on the redirect.

1. **Set `clientId`.** This required attribute is the OAuth client ID of the desktop app registration at the provider, which is a public client that uses PKCE.
2. **Point to the provider.** Supply an HTTPS `issuer` that supports OIDC discovery, or supply `authorizationUrl` and `tokenUrl` together instead. For `issuer`, take the discovery URL and remove `/.well-known/openid-configuration`. Finish it with a slash if the `issuer` value inside the discovery document has one.
3. **List the `scopes`,** separated by spaces. The audience of the token must match what the bootstrap server validates.
4. **Fix the port.** Set `redirectPort` to an integer and register `http://127.0.0.1:<port>/callback` at the provider. If the registered redirect URI specifies `localhost`, set `redirectHost` to `localhost`, which corresponds to `http://localhost:<port>/callback`. Use `localhost` only in that case. Entra ID accepts any loopback port, so for it the port stays unset.
5. **Write the key as one JSON string in the device management (MDM) profile.** With placeholder values, the content of that string is:

```json
{"clientId":"<client-id>","issuer":"https://idp.example.com","scopes":"<scope-a> <scope-b>","redirectPort":53682}
```

For this example port, the URI to register is `http://127.0.0.1:53682/callback`. Splitting the object into separate profile values such as `bootstrapOidc.clientId` does not work, and the app gives no warning: it silently uses the device-code sign-in instead.